**Q: I believe the Bio-Research plugin treats publisher journal access as its own category, apart from literature search, with Wiley as the included option. Have I got that right?**

You have. Journal access is a separate category in the Bio-Research plugin from Anthropic's anthropics/knowledge-work-plugins repository, and its included server is Wiley Scholar Gateway. The plugin's README lists John Wiley & Sons as the provider, for access to academic research and publications. Plugin files refer to the category with `~~journal access`, a placeholder for whichever tool the user connects there, and it is distinct from `~~literature`, which includes PubMed, bioRxiv and Consensus. As other options for journal access, the plugin's CONNECTORS.md names Elsevier and Springer Nature.